**`CLAUDE_ENV_FILE` in FileChanged hooks**

`CLAUDE_ENV_FILE` is available to Claude Code `FileChanged` hooks, which run when a watched file changes on disk. Variables that the hook writes to that file persist into subsequent Bash commands in the session. They last until the next `CwdChanged` event, fired when a shell command in the main conversation changes the working directory, and Claude Code clears them at that point.